Searching a Claude Managed Agents session for the exact flagged text can come up empty, since its events don't fully record Claude's input and output. Read the session in full when it appears in a Safety Case (a potential policy violation under the Enterprise Frontier Safeguards beta). That means listing the session's events and, where threads exist, the events of every thread. Both listings call for a key that can view sessions in the case's workspace, specifically a Developer API key.